A board member at a family-run manufacturer asks whether a vendor's principles should count when picking an AI supplier, or only its technology. Mark Greatrex, president of Cox Communications, addressed this in Anthropic's June 25, 2026 Q&A. He said he has become much more discerning about the values of the LLM (large language model) partners Cox works with. Looking at the companies under consideration, he asks who is going to shape and steer a path to the responsible use of AI. His answer: "Anthropic comes to the fore." Greatrex said this matters enormously to Cox because it is "a family-owned business focused on doing good," and that he leans toward the partners where he sees values alignment.